**Q: Continuous primary endpoint, e.g. blood pressure change. What goes into the sample size write-up in Anthropic's clinical-trial-protocol skill?**

For an endpoint like "Mean change from baseline in systolic blood pressure at 6 months," the skill in anthropics/life-sciences has Claude fill protocol Section 9.2 with the expected mean difference between groups, citing 2-3 similar trials that informed it, and the common standard deviation, also tied to similar trials. The statistical test is a two-sample t-test or ANCOVA adjusting for baseline. Two-sided alpha is typically 0.05 and power typically 80%. Allocation is 1:1 unless a different ratio is specified. The write-up names the formula or software used and ends with the calculated sample size per arm and the total for both arms.